**Q: If the sandbox can't start on some machine, the TypeScript Agent SDK just runs my commands without it, doesn't it? I'd like to know before I ship this.**

By default it does not. `SandboxSettings`, the object passed as the `sandbox` option of `query()` in the TypeScript Agent SDK, has a `failIfUnavailable` field that defaults to `true`. When `enabled` is `true` and the sandbox fails its startup check, the session stops at startup.

The fallback you describe is opt-in. Set `failIfUnavailable: false` and the SDK falls back to unsandboxed execution, printing a warning on stderr:

```typescript
options: {
  sandbox: {
    enabled: true,
    failIfUnavailable: false
  }
}
```

With that setting, commands run without sandbox restrictions whenever the startup check fails.